A logistics startup has built agents that help dispatchers plan their day, and Tomasz, the engineer responsible, notices a gap. The company's analysts study delivery data in their analytics system, but the agents never see any of it. He wonders how the numbers could reach the agents themselves instead of being relayed by a person.

The Google Cloud BigQuery connector in the Claude marketplace addresses this case. Its listing says: "Integrate analytical data into your agent workflows to achieve superior business results." The method it describes is connecting the agents with BigQuery, so that actionable insights are provided directly to them. The promise of better business results is the listing's own claim. For Tomasz, the relevant point is the direction of flow: insights from BigQuery go straight to the agents as part of their workflow. He can add the connector through the "Add to Claude" link at claude.com/marketplace/plugins/bigquery-connector.